To keep Claude's file tools in a Claude Desktop Code session reading only from the session's project folder and the Allowed workspace folders, Claude for Government admins have had a dedicated control since release 2026.09.25.1. Reads by those tools from other locations are stopped. The control is found under Sessions and access and is called **Block reads outside workspace folders**.